**What the MIT license on the assistant-ui components says**

The MIT license on the assistant-ui components copied into the assistant-ui × Claude Managed Agents quickstart (anthropics/claude-quickstarts) grants permission, free of charge, to any person obtaining a copy to use, copy, modify, merge, publish, distribute, sublicense and sell copies of the software. One condition applies: the copyright notice and the permission notice must be included in all copies or substantial portions. The software is provided "as is", without warranty of any kind, and the authors or copyright holders are not liable for any claim, damages or other liability.